**Q: Doesn't speed-to-lead draft a reply for every message that comes in, even a suspicious one?**

A: No. The digest that the speed-to-lead skill in Anthropic's Small Business plugin produces for scheduled runs has a ⚑ "held, no draft" section. A message listed there gets no reply draft, and the owner is told to verify it by a channel on file. The skill's made-up worked example is a payment request from a lookalike domain:

```
⚑ 1 held, no draft
   - "Terrance Bell" — asks you to pay a deposit to a new account today
     → sending domain is one letter off. Verify by the number on file.
```

The owner checks the request through the phone number the business already has.